`ccr_session_tags_updated` is an activity type in the Compliance API feed, available at `GET /v1/compliance/activities`. It records that the tags on a Claude Code session were changed: some tag keys had a value set or changed, or others had their value removed. The affected session is identified by `session_id`, with a value such as "cse_01HX...".